**How do we keep staff from falling back to personal Claude accounts?**

*New admin here. Once our Claude Enterprise plan winds down, I worry people will just use personal accounts with their work email or from our office network. Is there a control for that?*

There are two. As part of winding down Claude Enterprise after a move to Claude Desktop on a third-party provider (Claude Desktop on 3P), use **Restrict organization creation** and **Tenant Restrictions** to control personal accounts on your domain and network.

One detail matters if you deliver settings through the Enterprise Admin Console: that deployment has its own organization, so include the new organization's ID in the allowed list. With the console, Tenant Restrictions also take the place of blocking claude.ai and api.anthropic.com.